**Post-incident review: "missing data" alerts after CMEK went live on Claude Enterprise**

*Summary.* After our customer-managed encryption key (CMEK) took effect, monitoring raised three alerts about lost data. All three reflected expected CMEK behavior. A fourth finding came from a later drill.

*Alert 1: no OpenTelemetry events from the nightly scheduled task.* The task runs in the cloud within the unified Claude experience, which combines chat and Cowork. CMEK turns off OpenTelemetry export from cloud Cowork sessions, and cloud runs of scheduled tasks count among them. The task's name, instructions and run content are encrypted with our key. Such runs also can't use a member's computer, as Computer access is off.

*Alert 2: gaps in telemetry for chats.* The same export rule applies to whichever part of a unified-experience chat runs in the cloud. The chats themselves are under our key on the web, in Claude Desktop and in the mobile apps.

*Alert 3: skill and connector counts fell.* Both the claude.ai analytics dashboard and the Claude Enterprise Analytics API now leave chat usage out of these figures, unified-experience chat included. Custom connector names are hidden, and custom skills and custom plugins appear under a placeholder. Claude smart reports are off whatever our settings say, and members can no longer give thumbs up or thumbs down.

*Drill finding.* While the key was unusable, our exporter still listed Compliance API metadata for local sessions from users' machines, then failed on the messages endpoint, which returned 503 Service Unavailable. Transcript content is encrypted with our key, so it can't be served in that state.

*Actions.* We reset the alert baselines and made the exporter report that 503 separately from an empty transcript.